**We have zero data retention on an AWS account already. I figured that makes it the ideal home for our EFS platform on Amazon Bedrock. Right?**

It's the opposite: avoid that account. Setting up as an Enterprise Frontier Safeguards (EFS) platform involves turning off two things at the account level, EFS itself and Enterprise Data Controls. Doing so could end the account's zero data retention as well. The same warning covers any AWS account where EFS is on for your company's own traffic, because the setup steps would switch it off there. Run your customers' traffic through an account that has neither zero data retention nor EFS for your own use.